`healthy` can stay `true` for a customer-owned Amazon S3 bucket that has stopped working. In the Admin API for Enterprise Frontier Safeguards (beta), `healthy` reports whether the latest check passed and `last_checked_at` reports when it ran. Both are set when the bucket is activated and when it passes Anthropic's check before being attached as `safeguards_storage`. On Claude Platform, the daily check sets them too when it reaches a result. A day with no result leaves both fields as they were.